**The "This session belongs to another account" dialog and Remote Control**

The "This session belongs to another account" dialog can appear in Claude Code after the signed-in claude.ai account or organization changed and you restarted Remote Control with `/remote-control` in your terminal session. If sending a message brings up the dialog, Remote Control turns off again. Answer the dialog in your terminal first, and then run `/remote-control` once more to turn the connection back on.